**Parsing a list of external keys from the Claude API**

Code that handles a listing of an organization's external key configs has two things to read from the top-level response object: the configs themselves and a marker saying whether more remain. The configs are `ExternalKey` objects collected in the `data` array. The marker is `next_page`, which needs a nullable string type because it can be a string or null. Those two fields make up the return value of `GET /v1/organizations/external_keys`, the Claude API's List External Keys endpoint.